# How to Inspect a GEO Study with sra_geo_fetch.py

The nextflow-development skill in Anthropic's bio-research plugin includes a script, `scripts/sra_geo_fetch.py`, for working with studies in NCBI GEO/SRA. Three of its subcommands let you examine a study before you download any FASTQ files. In the commands below, `<GEO_ID>` stands for a study identifier such as GSE110004.

**Get the study metadata.** Start with `info`:

```bash
python scripts/sra_geo_fetch.py info <GEO_ID>
```

The output includes the study title and summary, the organism with an auto-suggested genome, the number of samples and runs, the data types (RNA-Seq, ATAC-seq, etc.), the estimated download size and a suggested nf-core pipeline.

**Keep a copy.** Add `-o` and a file name to write the study information to JSON:

```bash
python scripts/sra_geo_fetch.py info GSE110004 -o study_info.json
```

**See how the samples are grouped.** Run `groups` next, particularly if the study mixes data types:

```bash
python scripts/sra_geo_fetch.py groups <GEO_ID>
```

Samples are organized by data type and layout, and each group is shown with its count, GSM range and estimated size. Below the table, the command prints the group names that the `--subset` option accepts. A name joins data type and layout with a colon, as in "RNA-Seq:PAIRED" or "RNA-Seq:SINGLE".

**Look at individual runs.** The `list` subcommand prints the runs of the study, and `--filter` narrows them by data type:

```bash
python scripts/sra_geo_fetch.py list <GEO_ID>

# Filter by data type
python scripts/sra_geo_fetch.py list GSE110004 --filter "RNA-Seq:PAIRED"
```

After reviewing the groups, decide which subset to download if the study has multiple data types.